**Blocking a model switch or responding to one**

Keeping a session from moving to a particular model requires code that runs before the requested switch takes place. In the Claude Agent SDK, the hook event (callback trigger) that fires then and can block the switch is `PreModelSwitch`. Handing Claude guidance written for the new model calls for the event that fires when the session's model changes, automatic fallbacks included, and that is `PostModelSwitch`. Neither is in the Python SDK; both require TypeScript.